**New here. Before trying cheaper Claude setups against my eval, is there anything I should measure first?**

Yes: the noise bar. In an eval-driven search for lower cost in a Claude-powered app, the noise bar is the size a difference in score or cost must reach before you believe it. It has to be a number, and you need it before round 1.

You get it by running your current configuration several times with nothing changed. Whatever spread shows up across those repeats is variation that no edit caused. Write that figure down, then start testing candidates. When a later round shows a cheaper bill or a slightly different score, compare the delta with the bar. A delta smaller than the bar is not large enough to be believed.